Isolation is a defining property of the code execution tool in the Claude API, the server-side tool that runs Claude's code in a container. That container is fully sandboxed, so code inside it cannot reach the internet. The practical result concerns dependencies: no additional packages can be installed at runtime, which limits Claude's code to the pre-installed libraries, such as pandas, matplotlib and sympy.